Ethan's team ships an Agent SDK application that launches Claude Code, and he wants it to keep one troublesome plugin catalog out of its sessions. IT already blocks two other catalogs and has locked policy down, so he worries that his entry will be rejected or will overwrite theirs.

Neither happens with `blockedMarketplaces`. His app passes it in parent settings, the settings a host supplies when starting Claude Code, which IT accepts through `parentSettingsBehavior: "merge"`. A parent-supplied marketplace blocklist passes Claude Code's filter even with all five `allowManaged*Only` locks set. It adds to any blocklist that a managed source sets, since a blocklist can only restrict further.

Sessions started by Ethan's app therefore block all three marketplaces: IT's two and his one. This behavior requires Claude Code v2.1.282 or later.